An engineering director tells Sofia, who manages the company's Claude Desktop deployment, that developers should keep reading outside websites inside the app, but Claude shouldn't read or click anything on them.

The `browserExternalPageTools` managed setting fits. Set to `"disabled"`, it turns off Claude's tools on external pages in the Browser pane, the built-in browser of Desktop's Code tab. Users can still visit external sites, while Claude's tools can't read or act on them.

```json
{ "browserExternalPageTools": "disabled" }
```

Had the director wanted external sites blocked for both users and Claude, Sofia would set `disableBrowserExternalNavigation` to `true` instead. Either setting also restricts the built-in browser in Desktop's Cowork (its area for longer agentic work) and chat, and restricts more there than in the Code tab, because localhost pages are affected too.